**String comparison on an enum fails: "Pending" versus "pending"**

*My schema's enum lists lowercase statuses. On `claude-sonnet-5-5`, one came back capitalized and my equality check broke. A colleague on a newer model says that our debugging notes should be interchangeable. Are they?*

Not entirely. Some causes of problems with structured outputs, the Claude feature that constrains responses to a JSON schema, differ on Claude 5.5 and earlier models. Enum values with different capitalization are one example, and it fits what you saw. When you troubleshoot, establish first whether the model is Claude 5.5 or earlier, and consult Anthropic's page "Structured outputs on Claude 5.5 and earlier" for those models. Schema complexity advice has a model-specific step as well: on Claude 5.5 and earlier, also reduce optional parameters.